**Q: Our Working Group is building a Model Context Protocol (MCP) extension. Who officially "owns" it, and can we just pick someone ourselves?**

The role you mean is the Extension Maintainer, defined in SEP-3392 (Extension Lifecycle, a Final Process SEP created 2026-09-25). An Extension Maintainer is a maintainer of the extension's repository whose name appears in that repository's `MAINTAINERS.md`, the way `ext-tasks` already does it. Your group doesn't make the appointment. The MCP Core Maintainers do, and they normally choose the leads of the associated Working Group, or the facilitators when the extension belongs to an Interest Group. Every MCP extension MUST have at least one Extension Maintainer, so an extension cannot be left with that list empty.